**A short glossary for a Keycloak realm that trusts self-hosted Claude Managed Agents**

*Workload authorization grant.* A grant that a self-hosted Claude Managed Agents deployment signs and that an authorization server, here Keycloak, accepts. Keycloak does not examine the grant's `typ`, `agent_id`, or `resource`, so other parts of the setup do that work, and none of the setup steps is optional.

*Dedicated realm.* The stand-in for the `resource` check. It serves one deployment's agents and one single-tenant MCP server.

*Agent user.* The stand-in for the `agent_id` check. Each agent and each subagent gets a Keycloak user of its own.

*`platform` claim.* The stand-in for the `typ` check. Grants are the only thing that carries this claim, so the realm requires it.

*Client profile and client policy.* The pair that enforces the claim. The profile contains a `jwt-claim-enforcer` executor that limits `platform` to the value `managed_agents`. The policy applies that profile, and its `identity-provider-alias` condition lists the deployment's provider.

*Identity provider.* The deployment's entry in the realm, of type **JWT Authorization Grant**, configured with the deployment's issuer URL. **Use JWKS URL** is turned off.

*Key set.* A file from the deployment that Keycloak stores twice. One copy is pasted into the provider's **Validating public key** field. The other is imported on the **Keys** tab of the deployment's client, as a **JSON Web Key Set**.

*Introspection client.* A second client that exists only if the MCP server introspects tokens. It has **Client authentication** on and **Standard Token Exchange** off. A realm whose MCP server doesn't introspect has no need for one.